**Q: I'm new to equity research and was reading the templates in Anthropic's initiating-coverage skill. Am I right that they show four years of history and five years of forecast?**

Yes. The expense, income statement and cash flow templates in Task 2 (Financial Modeling) of the initiating-coverage skill, found in the equity-research plugin of Anthropic's financial-services repository, share one header of nine annual columns:

```
2021A   2022A   2023A   2024A   2025E   2026E   2027E   2028E   2029E
```

The suffix A marks an actual year and E marks an estimated one. The four actual years, 2021A through 2024A, come first. Five estimated years follow, running from 2025E through 2029E.